The Contentsquare plugin for Claude provides three top-error tools: getTopErrorsBySessionsWithErrors, getTopErrorsByImpactOnGoal and getTopErrorsByMissedOpportunity. Two related tools concern pages rather than errors, namely getTopPagesBySessionsWithErrors and getTopPageGroupsByLostConversions. Together these five tools are part of the 21 listed on Contentsquare's page in the Claude marketplace on claude.com.